An engraving service turns handwritten scores into sheet music through a custom tool that takes minutes. Its developer wants a log line that says who answered each request, and he plans to work it out from timestamps.

Timing settles only half of the question in a Claude Managed Agents (beta) session with async tools, where the server (when it closes a call) or one of the agent's scripts can also write a `user.custom_tool_result`. On the stream of the thread that made the call, a call has at most one result event. If that event appears before the client sends its own result, someone else wrote it. If it appears after the client has sent, the call ID doesn't reveal the writer. His log can say "not ours" in the first case, but in the second the ID alone can't support "ours".